**Our identity provider syncs groups into Claude Enterprise. For an urgent change, a key with write access can override the membership, right?**

It can't. A group provisioned by your identity provider carries `source_type: "scim"`, and the provider owns who is in it. The Admin API answers 400 in both directions for such a group: to `POST /v1/organizations/rbac_groups/{rbac_group_id}/members` when you add someone, and to `DELETE /v1/organizations/rbac_groups/{rbac_group_id}/members/{user_id}` when you remove someone. Holding the `write:rbac_groups` scope makes no difference. Make the change in the identity provider instead. The API can still read these groups. Membership edits work on groups with `source_type: "direct"`, meaning those your enterprise created in claude.ai organization settings or through the API.